`/ralph-loop <PROMPT> [OPTIONS]` is the command of the Ralph Loop plugin that starts a Ralph loop, in which Claude gets the same prompt repeatedly, in the current Claude Code session. It has two options. `--max-iterations <n>` sets the maximum number of iterations before auto-stop, and `--completion-promise <text>` sets the promise phrase that signals completion.

```
/ralph-loop "Refactor the cache layer" --max-iterations 20
/ralph-loop "Add tests" --completion-promise "TESTS COMPLETE"
```